**Q: Lost my event stream to a Managed Agents session. C#. What order do I do things in to get back?**

Stream first, status second, history third. For Claude Managed Agents (beta, under `client.Beta` in the C# SDK):

```csharp
var events = client.Beta.Sessions.Events;
using var stream = await events.WithRawResponse.StreamStreaming(session.ID);
var status = (await client.Beta.Sessions.Retrieve(session.ID)).Status;
var history = (await events.List(session.ID)).Paginate();
```

A stream delivers only events that happen after it opens, so it has to be connected before you look at the past. Use `WithRawResponse` for this, since plain `StreamStreaming` doesn't connect until you start reading it. The status and history then tell you whether the session has finished or has tool calls still waiting for an answer.